Suppose a `get_doc` call to the Claude Platform docs MCP server fails, or the session has none of that server's tools. Current documentation is still reachable: request the page directly from platform.claude.com with `curl` or a web fetch tool, and actually try it before concluding that access is blocked. The response comes back as Markdown for docs URLs that carry the `.md` suffix.

```bash
curl https://platform.claude.com/docs/en/release-notes/overview.md
```